**Cutting writing time without spending more**

The time Claude spends writing output falls when there is less to write. A prescribed response format achieves that, and so does lowering effort, the setting for how many tokens the model spends; neither raises the bill, though each must pass a quality eval. Measuring what they deliver alone gives a baseline for judging the Claude API's paid route, fast mode, which requires the same eval.